A procurement officer at a university has several AI vendors on a shortlist and wants to learn which criteria mattered to a school that has already decided.

Jeff Rubin, Chief Digital Officer at Syracuse University, gave his reasons for picking Anthropic and Claude in a customer Q&A that Anthropic published. He named the quality of the models first. He then said mission alignment with higher education was "perhaps more importantly" a factor, pointing to Anthropic's high ethical standard, its safety and its values as matching what Syracuse wants to do. Rubin also described the relationship: from the beginning, he said, Anthropic looked at Syracuse as a partner, not a customer. That mattered to him because he believes Syracuse is on the leading edge of implementing AI and wanted a vendor that would listen and align its offerings with the university's evolving needs.